Someone who wants practical defaults for running Model Context Protocol (MCP) servers on their own laptop or workstation, usually started over stdio, should look at MCP's Local Server Security guidance (docs version 2026-07-28). It also applies to machines that an organization's users control. Questions about OAuth flows, token handling, state handle hijacking or confused deputy attacks belong to a different threat model, the protocol-level one, and are not answered there. Remote and hosted servers need different controls and are excluded too, as are physical-access attackers and targeted nation-state attacks.